**`ANTHROPIC_ENVIRONMENT_KEY` from the admin CLI**

`ANTHROPIC_ENVIRONMENT_KEY` holds the environment key for your own workers on a self-hosted Claude Managed Agents server. `cma-server-admin bootstrap` prints it in one of three export lines, followed by a command that starts a worker and by the key's ID and expiry:

```text
export ANTHROPIC_BASE_URL='http://127.0.0.1:8400'
export ANTHROPIC_ENVIRONMENT_ID='env_...'
export ANTHROPIC_ENVIRONMENT_KEY='sk-ant-oat01-...'
# key id: 'etok_...'  expires: '...'
```

The key appears only once, so put it in your secret manager along with its ID and expiry. It stops working after 365 days and must be replaced before then.